# Decision Guide: The Criteria Behind Dolly's Choice of Claude

Dolly, a small company that builds grading and lesson tools for UK teachers, chose Claude and deployed it through Amazon Bedrock. The questions below reconstruct its criteria from the statements of co-founder and CTO Owen Morgan in Anthropic's case study, which does not name a Claude model version.

**Can one prompt hold everything the grading task needs?** A context window is the amount of material a model can take in at once. Morgan called Claude's large context window crucial: "It lets us include full essays, curriculum standards, and historical student performance in a single prompt without losing focus on the grading task."

**Does the feedback sound like a teacher's?** According to Morgan, Claude consistently produces the clear, constructive feedback that teachers would write themselves. He described it as "encouraging, academically appropriate, and focused on helping students improve."

**Are structured outputs reliable?** Dolly needed feedback formatted consistently and key information extracted from student work. Morgan said that Claude's accuracy in generating structured outputs surpassed that of other models in Dolly's own evaluations.

**Can the model handle handwriting?** Handwritten work is common in most classrooms. Dolly uses Claude's vision features to turn it into digital text, keeping the original formatting, spelling errors and grammar mistakes, so teachers receive accurate digital copies of physical assignments.

**Does the deployment route keep control of the data?** For schools handling sensitive student data, that control was non-negotiable. Morgan said that Amazon Bedrock lets Dolly maintain control of data sovereignty and fits its existing deployment and monitoring processes.